Device-code sign-in to Azure AI Foundry from Claude Desktop on 3P (third-party) depends on a property of the Entra ID app registration: it has to allow public client flows. Claude Desktop identifies that registration by its application (client) ID, supplied as a string in the "Entra ID client ID" setting. Supported since version 1.9255.0, the setting corresponds to the managed-configuration key `inferenceFoundryClientId`.